"Auto-connect" is an option that some Claude organizations see while adding a custom connector on a Team or Enterprise plan. It lets members connect without signing in themselves. An owner comes across it in Organization settings > Connectors, at the step of clicking "Add," hovering over "Custom," and selecting "Web," but the setup for it takes place after the connector has been added.